**Q: I'm wiring up alerts. Among `running`, `rescheduling` and `terminated`, which ones should wake somebody up?**

Here's what each means for a Claude Managed Agents (beta) session:

- `running`: the agent is actively executing.
- `rescheduling`: a transient error occurred and the platform is retrying automatically.
- `terminated`: the session has ended, either because of an unrecoverable error or because it was archived.

`terminated` is the one to look at, but it has two possible causes, so exclude sessions that you archived on purpose before paging anyone. `rescheduling` indicates an error that is already being retried without your involvement. Don't read `terminated` as normal completion either: a session that finishes its work goes to `idle`.